At a logistics company, a platform engineer named Farid is asked to set up a recurring code review. His team configures everything through API calls, and he does not want another machine running a scheduler and an agent process.

Managed Agents is the option for him, in place of a self-scheduled Claude Agent SDK reviewer. It provides managed hosting configured through the Claude API, and it hosts both the agent loop and its workspace. To make the review recur, Farid creates a scheduled deployment, which starts a session on a cron cadence that he sets.

He should weigh two points first. As of August 26, 2026, Managed Agents is in beta. The repository under review also enters the hosted session workspace. Running the scheduler and review environment himself would mean following the Claude Cookbook scheduled repository reviewer recipe instead.